JSON outputs, the mode of Claude structured outputs that returns JSON matching a schema, can yield an array that stops after its first item on supported models such as `claude-opus-5-6`. This can happen when each item's last property is long free text, such as a note. The fix has two parts. Make the free-text property required, and allow `null` if the input might lack it. Then list a short required property after it, so that the free text no longer comes last.